Capitalization is what separates the Go and C# settings for the beta Claude Platform on AWS client. A region is `AWSRegion` in Go and `AwsClientOptions.AwsRegion` in C#. An API key is `APIKey` versus `ApiKey`, a named profile is `AWSProfile` versus `AwsProfile`, and an AWS key pair is `AWSAccessKey` with `AWSSecretAccessKey` versus `AwsAccessKey` with `AwsSecretAccessKey`, where each C# name is a property of `AwsClientOptions`. Go projects run `go get github.com/anthropics/anthropic-sdk-go/v2/aws` and call `anthropicaws.NewClient()`. C# projects run `dotnet add package Anthropic.Aws` and use `AnthropicAwsClient`.